Separating data from diagnostics is a design practice for Agent Skill scripts that assigns each output stream a job. Structured data goes to stdout (standard output). Progress messages, warnings and other diagnostics go to stderr (standard error). The agent can then capture clean, parseable output and still consult the diagnostic information when it needs to. A flag documented as `--verbose  Print progress to stderr` follows this split.